The `ant beta:worker` group of `ant` CLI commands pays no attention to `--profile`. Passing `--profile cma-server`, the profile from terminal login, therefore does not route them to a self-hosted Claude Managed Agents server. They reach it once the variable is set in that terminal:

```bash
export ANTHROPIC_BASE_URL=https://cma.example.com
```

Without the variable, a request can go to `api.anthropic.com`. When a developer's worker has sent its environment key there, replace the key.